Before letting Claude near an investigation, a systems administrator at a federal office wants boundaries written down. He has not settled which systems it should read, whether it may alter anything, or who looks over its conclusions before a server is taken offline.

Anthropic's webinar "Best Practices for Government: Cyber Defense and Incident Response with Claude," scheduled for January 27, 2027, announced topics on these questions. One was how analysts can start investigations with more context and "check Claude's work before anyone acts." Another was "How to decide what Claude can see, what it can change, and what people review."

That wording gives him an outline with three headings: what Claude can see, what Claude can change, and what people review. The first topic supplies the order of steps, with an analyst's check of Claude's work coming ahead of any action.